Jonas misspelled two names in the traffic mix for his MCP server's load test. The wrong tool name stopped the run at once, but after he fixed it, the wrong document address let the run finish with a pile of failures.

The MCP Inspector treats the two cases differently in a `--load-scenario` run, which mixes `tools/call`, `resources/read` and `prompts/get` steps. Tools are checked up front, so a missing tool exits `5` with `tool_not_found` before the clock starts. Resources and prompts are not checked, because a server may serve URIs or prompts that it doesn't list.

A bad `uri` or `prompt` therefore shows up as that step's `errors` in the summary's `steps` array. If Jonas typed the following when he meant `docs://readme`, he would find the failures in that step's entry:

```json
{ "method": "resources/read", "uri": "docs://readem", "weight": 2 }
```